**Q: Every Friday I ask Cowork to pull status for the same client. Can that recur, and will it know the client's background when it runs?**

Yes on both counts, if you make it a scheduled task inside the client's project. A Claude Cowork project is a workspace tied to one stream of work, and its scheduled tasks are recurring runs that belong to it. A Friday status pull is a typical one, as are a pre-meeting brief and an end-of-month rollup. You set a scheduled task up from a conversation inside the project, so open the client's project and arrange the Friday run from a conversation there. It then runs with the project's context every time.